**Self-check exercises: running Claude on AWS**

**1. A manager says, "We're on AWS, so we have same-day parity." What must you ask?**
Ask which platform is meant. Same-day parity describes Claude Platform on AWS, which Anthropic operates. Amazon Bedrock is a separate, third-party platform, like Google Cloud Vertex AI and Microsoft Foundry.

**2. A request to Claude Fable 5.2 on Bedrock sets `cache_control` at the top level. Predict the result.**
It gets a 400. Fable 5.2 and Claude Mythos 5.2 run on Bedrock's `bedrock-runtime` endpoint, which rejects this form, known as automatic prompt caching. Explicit cache breakpoints are the way to cache there.

**3. A design for Claude Mythos 5.2 on Bedrock changes its tools partway through a conversation and drives the user's own browser through an SDK class. Is it safe to build?**
No. For Mythos 5.2 and Fable 5.2 on Bedrock, Anthropic's docs do not list mid-conversation tool changes or the SDK classes that connect browser use or computer use to your own browser or desktop. The tool runner compaction helper and fallback credit are unlisted too, and none of these should be counted on.

**4. An app needs the server-side web search tool, which Bedrock does not support. What are the options?**
Use the first-party Claude API surface, where web search is generally available, or choose a different approach. The availability check belongs before coding begins, on Bedrock, Vertex AI, Foundry or Claude Platform on AWS alike.